**Decision guide: is this task a candidate for Claude Cowork? Tests drawn from Jamf**

Claude Cowork lets Claude work with a user's local files and complete tasks autonomously, and Anthropic aims its agentic capabilities at non-technical knowledge work. The tests below apply what Nick Benyo, a software engineer at Jamf, told Anthropic about his company's experience.

**Does the task have structure?** Benyo advises looking for high-value knowledge work that involves a checklist, inputs to collect, data to pull in and outputs to produce. Such work suits the interactive elements he recommends leaning into: the task list, the ask-question feature and the MCP calls visible on the side.

**Is it annoying and repeatable?** For a first skill, meaning a guided workflow built in Cowork, he suggests a workflow that is annoying, structured and repeatable, chosen without overthinking.

**Do people rush it or avoid it?** Jamf's engineer self-evaluations showed that pattern. Benyo said engineers either hurried through them or felt overwhelmed and skipped them, so managers received inconsistent results. Once a skill guided the process, he said, engineers felt they had had a real conversation rather than a round of awkward self-promotion.

**Does it currently wait on a BI tool or an engineer?** At Jamf, people across the organization handled data blending, analysis and bespoke dashboards in Cowork in minutes. Benyo's biggest surprise was that engineers were not the ones driving the broadest adoption.

**Can the person say what they want?** Benyo said nobody had to teach colleagues to write a skill or explain MCP servers. In his view the barrier is not technical skill but knowing what you want and making sense of what comes back.